# How Claude Code managed settings appear in the Compliance API

An organization's Claude Code managed settings have a serving mode. In one mode the organization uses a single organization-wide settings document. In the other it uses group-based profiles, where user groups are mapped to settings profiles. The Claude Compliance API lists activities at `GET /v1/compliance/activities`, and several activity types describe this arrangement.

A switch between the two modes is recorded as `org_claude_code_managed_settings_mode_updated`. Its `previous_mode` field holds the mode in effect immediately before the switch, and `current_mode` holds the mode immediately after. Both fields take one of three values: `"group_based"`, `"org_level"` or `"unspecified"`.

Profiles have records of their own. A new profile produces `org_claude_code_managed_settings_profile_created`, which carries the `profile_id`, the profile's initial version number in `current_version`, and an optional `attestations` array. The record points to the profile's contents by identifier and version only, so the settings document cannot be read from the activity.

The assignment list connects groups to profiles. It is a ranked mapping of user groups to settings profiles, and it can also name a catch-all profile for users who belong to none of the listed groups. When the list is replaced, the feed records `org_claude_code_managed_settings_assignments_updated`.

Two kinds of tagged ID run through these records, and the prefix tells them apart. An ID that starts with `cmsp_` names a settings profile, and an ID that starts with `rbac_group_` names a user group.